A controls engineer plans to start the production report from cron at night and hopes the shared dashboard will be fresh by the time the shift arrives. He asks whether he can promise that to the floor.

He cannot yet. The scheduling document of Claude for Manufacturing, a plugin in Anthropic's claude-plugins-official repository, says it is unverified whether a scheduled, unattended session can publish at all. No scheduled run has been observed publishing or updating an artifact.

The plugin handles the uncertainty at run time. What the document calls the pulse checks for the publish tools on every run. When they are absent, it falls back to the page in the conversation and says the dashboard was not updated. A skill, one of the plugin's markdown instruction files, never claims that a scheduled run published anything, since only that run's own tool results can say so.